A custom tool search on the Claude Messages API has to be answered once, after the search has finished. The application doesn't send an early `status: "running"` reply for it. It sends a single final result, the kind of `tool_result` that ends the call, with nothing inside except the `tool_reference` blocks. The reason is a limit of async tools: a call whose result carries `tool_reference` blocks can't be async.